**Asking Claude for a ranking as a list of numbers**

A comma-separated list of index numbers is the whole output requested from Claude when it reranks retrieved documents in the Claude Cookbook guide on retrieval augmented generation (July 2, 2024). Each document appears in the prompt after its index in square brackets, and the task statement in the Python f-string is:

```text
Your task is to select the only {k} most relevant documents from the list to help us answer the query.
```

Here `k` is how many documents to keep. The numbers must come in order of relevance, and the prompt names the XML tag that has to enclose them: `<relevant_indices>`.